**Ask, run, report back: the shortest tool round trip on the Claude API**

Booking one meeting through a Claude tool involves a pause in the middle. The application first asks `claude-opus-5-6` to schedule the meeting and gets back a call to `create_calendar_event` instead of a confirmation. It runs the tool, sends the outcome in a second request, and then receives the confirmation text. Both requests are `client.messages.create` calls in the Anthropic Python SDK. This shape, with a single tool, message, call and result, is the single-tool, single-turn pattern, and no tool-using program is smaller.